`bundle add anthropic` is the Bundler command that installs the Anthropic Ruby SDK, adding its gem to your application's `Gemfile`. The SDK is Anthropic's library for calling the Claude API from Ruby, and it requires Ruby 3.2.0 or higher. Any application on such a version can use it.

```bash
bundle add anthropic
```